One path, /v1/memory_stores/{memory_store_id}/memories/{memory_id}, serves reading, updating and deleting a single memory in a memory store, with GET, POST and DELETE as the verbs. In the Anthropic Go SDK's beta API, a read, an update or a newly created memory yields `*anthropic.BetaManagedAgentsMemory`, and a deletion yields `*anthropic.BetaManagedAgentsDeletedMemory`. The methods for that path are `Get`, `Update` and `Delete` on `client.Beta.MemoryStores.Memories`, while creation belongs to `New`.

```go
// getParams is an anthropic.BetaMemoryStoreMemoryGetParams
memory, err := client.Beta.MemoryStores.Memories.Get(ctx, memoryID, getParams)

// deleteParams is an anthropic.BetaMemoryStoreMemoryDeleteParams
deleted, err := client.Beta.MemoryStores.Memories.Delete(ctx, memoryID, deleteParams)
```